**How would I sort support tickets into billing, bug or feature request with the Anthropic Python SDK, minus the reasoning?**

Ask for the label only, turn thinking off in the Messages API call, and print the text blocks. This version uses Claude Haiku 5.5:

```python
import anthropic

client = anthropic.Anthropic()

prompt = (
    "Label this ticket billing, bug, or feature request. "
    "Reply with the label only: The export button crashes the app."
)

response = client.messages.create(
    model="claude-haiku-5-5",
    max_tokens=1024,
    thinking={"type": "disabled"},
    messages=[{"role": "user", "content": prompt}],
)

for block in response.content:
    if block.type == "text":
        print(block.text)
```

Running it on Claude Sonnet 5.5 takes two edits together: `model="claude-sonnet-5-5"` and `thinking={"type": "between_tools"}`. Changing only the model won't work, since a model accepts at most one off value. Both models require `high` effort or lower.